Which of the additions in Claude Haiku 5.5 forces work on a client written for Claude Haiku 4.5? A developer can ignore the browser use tool, leave `effort` unset while adaptive thinking runs by default, and take the larger context window and output limit without editing anything. That leaves one of the four new items: safety classifiers, which can decline a request. Client code must handle the resulting `stop_reason: "refusal"`. Breaking changes and behavior changes are separate categories with required fixes of their own.